`BetaMcpToolset` is the tool half of the MCP connector in the Claude API Java SDK. It is built with `.mcpServerName(...)` and added through `.addTool(...)`, and it does not stand alone: the same request also needs `.addMcpServer(...)`. Because the connector is beta, both calls go on the `MessageCreateParams` from `com.anthropic.models.beta.messages`, and the request is sent through `client.beta().messages()`.

```java
.addMcpServer(...)
.addTool(BetaMcpToolset.builder().mcpServerName(...).build())
```